Catalog and targeting is one of the key capabilities of the PubMatic MCP (Model Context Protocol) connector for Claude. It is meant for PubMatic accounts of the Buyer or Activate Advertiser type. The capability covers seven areas: geo-locations, devices, ad sizes, creatives, audiences, products, and deal lists. Access follows the connected account, since the connector shows only the tools that the authenticated PubMatic account is entitled to.